**`kid` as a signal to reload Anthropic's keys**

`kid` is the header field in a Claude Managed Agents workload authorization grant that identifies which of the issuer's keys verifies the signature. These grants are short-lived JWTs, in beta and available by request. Anthropic rotates the signing keys, so an authorization server can meet a `kid` that is missing from the keys it holds. That event calls for refreshing the key set. Apart from such events, the server should also refresh the set regularly.